Tom manages investments for a family office and saves every company's paperwork in its own folder on his laptop. Each time he wants Claude to review a biotech name, he drags in the annual report, then the quarterly report, then the proxy, the trial protocol and the patents, one after another, and sometimes he skips one by accident.

The Claude Desktop app suits him: when filings are already on the user's computer, it can read them directly from a folder, so he doesn't need to upload each file individually. This route is optional, and attaching the PDFs also works. Either way, completeness is his job. The folder should hold the 10-K, 10-Q, proxy, clinical trial protocol and patent filings, because a missing filing doesn't announce itself and cross-document findings depend on the documents being in context together.